`/health` is the liveness endpoint of the research agent in Anthropic's claude-cookbooks repository, and Modal does not probe it on its own. For any Modal deployment that lives longer than a demo, the cookbook's Modal hosting guide therefore advises pointing your own monitoring at `/health` and recreating the sandbox when the endpoint stops answering.